The `keep` option of `clear_thinking_20251015`, the thinking block clearing strategy in the Claude API's beta context editing feature, defines how many recent assistant turns retain their thinking blocks. It has two forms. The object `{"type": "thinking_turns", "value": N}` keeps the last N turns, and N must be greater than 0. The string `"all"` keeps every thinking block, which maximizes prompt cache hits, as in this Python edit:

```python
{
    "type": "clear_thinking_20251015",
    "keep": "all",
}
```